`roles/claude.viewer`, `roles/claude.user` and `roles/claude.admin` are the three predefined IAM roles of Claude Models on Google Cloud (Anthropic managed), and you grant them on the Google Cloud project. Because the grant sits at project level, it covers every workspace in that project. Someone holding `roles/claude.user` on a project with three workspaces has the role in all three. The recommended way to give teams separate access is one Google Cloud project per team.